**Q: I've been looking for `installationSettings.delete(pluginID)` in Anthropic's TypeScript SDK and can't find it. How am I supposed to change or drop an installation setting on an organization plugin?**

The method is named `remove`, and it doesn't start with the plugin ID. In the Anthropic TypeScript SDK, a plugin installation setting is addressed by its target, the last segment of /v1/organizations/plugins/{plugin_id}/installation_settings/{target}. Both changing and removing take that target first:

```ts
await client.organization.plugins.installationSettings.update(
  target,
  { ...params },
);
await client.organization.plugins.installationSettings.remove(
  target,
  { ...params },
);
```

`update` sends a POST to that path and returns a `PluginInstallationSetting`. `remove` sends a DELETE to the same path and returns a `DeletedPluginInstallationSetting`. Each takes a params object as its second argument.